A fitness-coaching app added long-term notes to its agent, and jobs on the team's own servers began failing. The worker log reads `the work item carried no sessions token`. In Go, the same problem is the `ErrSessionMemoryNoToken` error.

For self-hosted workers in Claude Managed Agents (beta), the work item, a session's queue entry, has a per-session `secret` (`Secret` in C# and Go). The message means that this value did not reach the worker, and the work item fails. There are two possible causes: your code did not forward the secret, or memory stores on self-hosted sandboxes are not enabled for your organization.

Forward the work item's `secret` to the worker that runs the session. If the worker polls and runs sessions in one process and still logs this message, contact support.